**Reusing old error-handling code in a Claude loop with slow tools**

Existing tool code often turns failures into results through an SDK convenience function. When that code moves into a loop that uses async tools, where a slow call gets an early answer and a later one, find out which fields the function fills in. The Claude Messages API permits only one of two markers per `tool_result` block. If the function adds `is_error`, there is no room left for `status`. Write that block by hand, with `type`, `tool_use_id`, `content` and `status`, and leave `is_error` out.